**Merge into existing** prevents duplicate projects when you use both imports in Claude Desktop on Claude for Government: the Claude for Government Web import and a zip file import from another computer. Running both is allowed. If the web import already ran on the new computer, Claude Desktop lists the projects that are in both during the zip file import. Select **Merge into existing** so that each project appears once.